Less money saved and more scatter in the results: that is the trade offered by each further reduction of Claude's effort level during an eval-driven cost-reduction search. A second step down returns less than the first, and a third less than the second, as seen on representative benchmark evals (teams should re-measure on their own). Continuing to the lowest setting by default ignores this saturation. The rule for the effort lever is to stop inside the noise band, the eval's range of ordinary run-to-run variation.